**Letting Claude check in with users from an Agent SDK app**

An agent built on the Claude Agent SDK may pause in the middle of its work because it needs a person's input. It might want approval to remove files, or it might need to know which database to choose for a new project. Surfacing such requests and returning the user's decision is the application's job. Both approval requests and clarifying questions reach the application through one callback in the query options, named `can_use_tool` on `ClaudeAgentOptions` in Python and `canUseTool` in TypeScript.